**Sonnet 4.6, Amazon Bedrock, background compaction: yes or no?**

Not on the Amazon Bedrock list. For background compaction, the Messages API beta (`compact-2026-09-04`) that summarizes history while the conversation continues, Amazon Bedrock supports eleven models: Claude Fable 5.1, Claude Fable 5, Claude Mythos 5.1, Claude Mythos 5, Claude Opus 5.5, Claude Opus 5, Claude Opus 4.8, Claude Opus 4.7, Claude Sonnet 5.5, Claude Sonnet 5 and Claude Haiku 5.5.

Confirm which Bedrock offering you mean, because Amazon Bedrock (bedrock-runtime) is listed separately with a different set. Claude Sonnet 4.6 is included there. The difference runs the other way too: Claude Mythos 5 is supported on Amazon Bedrock but absent from the bedrock-runtime list.